**Q: What will I learn from the Low Latency Voice Assistant Notebook, and does it show numbers or only code?**

The Low Latency Voice Assistant Notebook, part of the ElevenLabs <> Claude cookbook in Anthropic's claude-cookbooks repository, includes performance metrics and comparisons at each step, so the impact of each optimization is visible.

It teaches how to use ElevenLabs for speech-to-text transcription, and how to generate Claude responses and measure their latency. From there it shows how streaming reduces time-to-first-token, the wait before the first piece of a response arrives, and how to stream text-to-speech so that audio playback is faster.